**The `/deploy-checklist` skill**

`deploy-checklist` is a skill in the Engineering plugin, which Anthropic publishes in its knowledge-work-plugins repository on GitHub. Its job is to generate a pre-deployment checklist that verifies readiness before shipping. A user invokes it as a slash command followed by the name of the service or release being deployed. The skill file gives the usage as:

```
/deploy-checklist $ARGUMENTS
```

The file's `argument-hint` field reads `"[service or release name]"`, which describes what belongs in the `$ARGUMENTS` position.